**Active** is the status in the Claude Console that marks a Linked billing app (Claude Platform OAuth, beta) as live, meaning that any eligible customer can link an organization to it. A new app begins in testing, where only the test users you name can link. From there you prove your domain, publish the app, and Anthropic reviews it. One exception applies: an app skips the review if Anthropic invoices the owning organization for its API usage.